**Classifying drugs and spotting precedent programs**

An antibody and a small molecule aimed at the same target count as two classes in the Clinical Trial Forecast skill (anthropics/life-sciences), since classes follow the granularity at which the literature compares drugs. Claude writes 10-30 of them and skips "other", "non-drug" and "unknown", which the tools supply themselves. Separately, it names 3-6 features that would make a different program a precedent whatever its indication. In `project.json`, the classes go under `registry.mechanism_classes` and the features under `registry.analog_features`.